A market-research agent reads web pages and posts summaries to a third-party workspace. Its developer worries that the text being posted comes from material he doesn't control, and he wants the fewest possible places where the real API key can be inserted.

In Claude Managed Agents (beta), a vault's `environment_variable` credential gives the sandbox a placeholder, and the true secret replaces it in outbound requests. The `injection_location` object chooses where that replacement happens. Request bodies are the broader exposure surface, because payloads are often built from whatever content the agent is handling. Most services, meanwhile, take their API key from a header.

Enabling `header` alone is therefore the narrower setup. When creating the credential, he includes this in `auth`:

```json
{"injection_location": {"header": true}}
```

Substitution for that credential is then confined to request header values.